A solo general counsel is mapping her acquisition workflow on a whiteboard. She has reviewed the target's contracts and knows there will be a list of tasks for closing, but she is unsure what comes in between and what passes from one stage to the next.

In the corporate-legal plugin from anthropics/claude-for-legal, the material-contract-schedule skill names two handoffs. Its input comes from diligence-issue-extraction, which supplies contract-level findings. The skill applies the purchase agreement's Material Contract definition to those findings to build the disclosure schedule, and it separately tracks which scheduled contracts require consent. Those consent items are then handed on to closing-checklist, where they go on the checklist. Her whiteboard would show three boxes in order: diligence-issue-extraction, material-contract-schedule and closing-checklist. Contract-level findings move along the first arrow, and consent items move along the second.